**My parser assumes that `GET /v1/skills` returns a bare JSON array. Will that work?**

It won't, because the top level of the response is an object. The Claude API's beta List Skills endpoint returns two fields:

- `data` is an array of `BetaSkill` objects, one for each skill on the current page.
- `next_page` is either a string token or `null`.

Point your parser at `data` to read the skills, and make sure the type you give `next_page` allows `null`. A string there is the token to send as the `page` query parameter for the next batch, while `null` tells you that there is nothing further to fetch.